A general counsel whose in-house team has never had written rules on AI use faces ten possible topics and wants to know which ones a first version needs. The policy-starter skill, in the ai-governance-legal plugin of Anthropic's claude-for-legal repository, offers a default for this case alongside its numbered checklist of policy sections.

For a law firm or in-house legal team that has never had an AI policy, the default starter pack is sections 1, 2, 3, 4, 5 and 9. Those are Scope, Permitted and prohibited uses, Approval and review, Disclosure, Data handling, and Review cadence and ownership. The skill suggests skipping the other four for v1: Training and certification, Incidents and reporting, Enforcement, and Glossary. The starter pack is a suggestion only, since Claude is told not to pre-decide, and the general counsel still makes the selection.